**Q: Our locked-down agent environment allows MCP servers but lists no hosts. Search used to work. Now the agent finds nothing at all. Bug?**

This matches a Claude Managed Agents change from October 7, 2026. In a cloud environment with `limited` networking, `web_search` began omitting results from hosts that `allowed_hosts` does not match. With no hosts listed, `web_search` returns no search result and `web_fetch` returns no page.

Your `allow_mcp_servers` setting doesn't alter that. It adds no hosts for these two tools, and `allow_package_managers` adds none either. List each host the agent should search or fetch in `allowed_hosts`, keeping in mind that doing so also opens the host to the sandbox.